Someone reviewing a list of chat metadata may want a link that leads to the chat in claude.ai. The Claude Compliance API supplies one with each entry, in the form `https://claude.ai/chat/abcdef01-2345-6789-abcd-ef0123456789`. In the List chats response from `GET /v1/compliance/apps/chats`, that viewing URL is stored in the field named `href`.